**How context editing (beta) works**

Context editing, a beta feature of the Claude API, acts when a request grows past a token count. The developer picks that count or uses the default of 100,000. Past the threshold, the API replaces the oldest tool results with placeholder text, a short note saying that each result was removed. The most recent few tool results are left as they are. In an AI agent that reads many log files, the oldest logs are the results that get replaced.